**Polling for and acknowledging self-hosted work from Go**

Polling an environment for self-hosted work is a GET request to /v1/environments/{environment_id}/work/poll, while acknowledging a work item is a POST request to /v1/environments/{environment_id}/work/{work_id}/ack. In the Anthropic Go SDK's beta namespace, each request produces an `*anthropic.BetaSelfHostedWork`. Pass `environmentID` when polling and `workID` when acknowledging. The polling method is `client.Beta.Environments.Work.Poll`, and the acknowledging one is `client.Beta.Environments.Work.Ack`.

```go
// pollParams is an anthropic.BetaEnvironmentWorkPollParams
work, err := client.Beta.Environments.Work.Poll(ctx, environmentID, pollParams)

// ackParams is an anthropic.BetaEnvironmentWorkAckParams
work, err = client.Beta.Environments.Work.Ack(ctx, workID, ackParams)
```